Grant writers spend hours in a drafting assistant on Claude Opus 5.5, which summarizes early discussion and resends recent turns unchanged. The developer wants to keep that design without rewriting sent history, and wants evidence that switching helps.

Under preserved thinking, replayed `thinking` blocks must match the conversation that produced them, so this keep-tail scheme fails on the kept turns. The `compact-2026-09-04` beta, on-demand compaction, provides an append-only form for keep-tail and for background compaction, where a summary is swapped in later.

Measure it like any other scheme, on one frozen set of eval inputs. The before number is the unchanged app run with `drop_block`, set in the eval runner's configuration and never in production code, recording `input_transformations` per response. Run the beta version the same way, then compare scores, token usage and `prefix_binding_mismatch` counts.